**Getting `invalid_request_error` while warming the Claude prompt cache**

A request that implies output but allows no tokens for it is refused by the Claude Messages API. If a cache-warming call comes back with `invalid_request_error`, check it for four things: streaming through `stream: true`, extended thinking through `thinking.type: "enabled"`, structured outputs through `output_config.format`, and a `tool_choice` set to `{"type": "any"}` or `{"type": "tool", ...}`. Any one of them is enough for rejection. These are limitations of the `max_tokens: 0` pre-warm request.